EFS setup for an internal organization, the one for staff use of Claude, happens in a new workspace there. Do it after the organization is created or linked and any copy of Legacy zero data retention (Legacy ZDR) has finished. An organization created in the Verification Portal can't send requests until it has its own credits or a contract. If you use US-only inference, check that every workspace in it has that setting before sending requests. Enterprise Frontier Safeguards (EFS) is in beta.